**Annotated timeline: abandoning a subagent that waits on a custom tool (Claude Managed Agents, Python)**

A coordinator in a Managed Agents (beta) multiagent session has delegated invoice lookups to a subagent, which runs in its own child thread. The thread belongs to no workflow run.

**Step 1.** The subagent calls a custom tool, one whose result the client supplies. The request is cross-posted to the primary thread with a `session_thread_id` naming the subagent's thread, which is now blocked on `requires_action`.

**Step 2.** The invoice service is down, and the developer chooses to stop that thread alone:

```python
client.beta.sessions.events.send(
    session.id,
    events=[{"type": "user.interrupt", "session_thread_id": thread_id}],
)
```

**Step 3.** The server closes the pending call with an error tool result reading `"Tool execution was interrupted before completion. Please retry."` Had several calls been pending, each would get that result.

**Step 4.** `session.thread_status_idle` is emitted again, now with `stop_reason: end_turn`. The server produces this event directly and never samples the model, so no model turn lies between steps 3 and 4.

**Step 5.** The developer archives the thread, which is allowed because it is idle.

**What could have been skipped.** If archiving was the only goal, steps 2 through 4 were unnecessary. Archiving demands an idle thread, and `requires_action` already counts as idle, so the thread was archivable right after step 1. An interrupt first is required only when a thread is running.

**What would change for a workflow run.** With dynamic workflows, the agent can start runs whose agents have threads of their own. Steps 3 and 4 do not describe those threads, which have separate interrupt rules. Step 5 would also be unavailable until the run is no longer open.